**What to record when the baseline is its own reference**

Variants in a pairwise eval of a Claude app get a win metric by being judged against the baseline, which raises the question of what the baseline's rows should hold in that column. Leaving it blank is not safe: a primary metric absent from the reference variant breaks the report. The fix is to fill those rows with the comparative metric's neutral value, for instance `win = 0.5`.